**Which crates and feature flags for typed Claude responses in Rust?**

Three crates and two features. For typed structured outputs with the Claude API's Rust SDK, where Claude's JSON response is deserialized into your own struct, run:

```bash
cargo add anthropic schemars serde --features anthropic/schemars,serde/derive
```

The command adds `anthropic`, `schemars` and `serde`. It turns on the `schemars` feature of the `anthropic` crate and the `derive` feature of `serde`. You then derive `JsonSchema` (from `schemars`) and `Deserialize` (from `serde`) on your type:

```rust
use schemars::JsonSchema;
use serde::Deserialize;

#[derive(Debug, Deserialize, JsonSchema)]
struct ContactInfo {
    name: String,
    email: String,
}
```

Name that type in `client.messages().parse::<ContactInfo>(params)`. The SDK sends its schema as `output_config.format` and returns the deserialized value in `parsed_output`.